A pub-quiz question generator lets hosts refine a round over many messages. Its developer hesitates to take the marker off last turn's message, fearing that everything saved so far would be thrown away.

Prompt caching in the Claude Messages API keeps that work. On each turn, `"cache_control": {"type": "ephemeral"}` goes on the final block of the final message, and blocks marked on earlier turns are not marked again. The system automatically looks up the longest previously cached sequence of blocks and uses it. A request sent within 5 minutes reads the formerly marked blocks from the cache and refreshes their lifetime, so a host who keeps replying keeps the history alive.

The usage in a `claude-opus-5-6` response confirms it: `cache_read_input_tokens` counts the conversation up to the previous turn, and `cache_creation_input_tokens` counts the new assistant and user turns.